**Binder Gauntlet's step catalogue: an overview**

Binder Gauntlet is a workflow in Anthropic's `anthropics/life-sciences` GitHub repository for designing and checking de novo miniprotein binders with Claude Code. Its file `binder-gauntlet/steps.md`, the step catalogue, divides the design-and-screen loop into numbered steps and labels each with the hardware it needs. The first five are:

| Step | Name | Hardware |
|---|---|---|
| 0 | Target preparation | CPU |
| 1 | Backbone generation | GPU |
| 2 | Sequence design | GPU, light |
| 3 | Complex re-prediction | GPU, the bulk of the time |
| 4 | Scoring, pose agreement and clustering | CPU |

How a step executes depends on the route. On a GPU machine, called Route A, a GPU step is a single tool run in the working folder. On a cluster, called Route B, it is a single batch job, and the working folder appears as `/work` inside that job. CPU steps run wherever Claude Code runs. Each script written for a step belongs under `jobs/`, next to its log.

Readers should not copy commands out of the catalogue. They are generic on purpose, and the catalogue says that "nothing here is a real flag of any tool." The real invocation of every tool on a given machine or image lives in the user's own `TOOLS.md`, which begins as a copy of `TOOLS.md.example`.

The durations are equally approximate. They are orders of magnitude for a first run: roughly thirty designs picked from a few hundred candidates of 50–120 residues, against one domain, on one data-centre GPU with 40 GB of memory or more. Because they shift with the tool, the build, the GPU and the lengths, the catalogue tells users to time their own first small batch and plan from that measurement.